**A worktree folder that Windows would not delete when leaving Claude Code**

On Windows, servers and shells that Claude Code had launched inside a git worktree could block deletion of its folder. Release 2.1.286 (September 30, 2026) reordered the steps: Claude Code first shuts down the servers and shells it started there, and the removal follows. The option affected is Remove worktree, part of the `/exit` command.